One curl command is enough for a GitHub Actions job to obtain the JWT (JSON Web Token) that it will exchange for an Anthropic access token under Workload Identity Federation:

```bash
curl -sS -H "Authorization: Bearer $ACTIONS_ID_TOKEN_REQUEST_TOKEN" "$ACTIONS_ID_TOKEN_REQUEST_URL&audience=https://api.anthropic.com" | jq -r .value > /tmp/gha-jwt
```

Here `jq -r .value` pulls the token out of the response, and the redirect stores it at `/tmp/gha-jwt`. The audience, `https://api.anthropic.com`, rides along as a query parameter. The job needs `id-token: write`. The URL and the bearer credential come from two variables the runner supplies: `ACTIONS_ID_TOKEN_REQUEST_URL` and `ACTIONS_ID_TOKEN_REQUEST_TOKEN`.